**I have a gluten allergy and I'm tired of repeating it whenever I ask Claude for meal prep recipes. Is there a way to make it stick?**

There is. Turn on "include sensitive topics in memory" in Claude's Memory settings. The option is off by default, since Claude does not normally save sensitive subjects such as health. Once it is on, Claude will remember details like a gluten allergy when it suggests recipes for weekly meal prep, which is the example Anthropic gave on August 25, 2026. Anthropic's stated reason for offering the choice is that "what some consider sensitive, others may consider useful for Claude to remember." You can switch the setting off again whenever you want.